**What did Anthropic add to Claude Marketplace in November 2026, and how big is it now?**

On November 4, 2026, Anthropic announced new agents and products on Claude Marketplace, the place where teams find partner tools and services to help them get more from Claude. The additions covered four areas: security, developer infrastructure, creative work and productivity. With them, the marketplace held over 25 partner agents and products as of that date. The figure counts the whole catalog, including earlier listings, and not only the items added in that announcement.